`FileUploadParams.builder().file(...)` supplies the content of an upload to the Claude Files API in the Anthropic Java SDK. It accepts three kinds of argument: a path such as `Paths.get("/path/to/doc.pdf")`, an `InputStream`, or a `byte[]`. The built parameters go to `client.files().upload(...)`, which needs SDK 2.56.0 or later and no beta header.

```java
FileMetadata meta = client.files().upload(
    FileUploadParams.builder()
        .file(Paths.get("/path/to/doc.pdf"))  // or .file(InputStream) or .file(byte[])
        .build());
```